**`--add-dir` trust prompt: No versus Esc**

The `--add-dir` trust prompt that Claude Code shows at startup had its No answer changed in version 2.1.336 (December 3, 2026). Answering No previously exited. After the change, No starts the session without that directory in most cases, though not in every case. Pressing Esc at the prompt was left unchanged and still exits.